A Claude Code user who wants to work with projects needs the new version of projects, which is in beta and functions in Claude Code only where it has been turned on. Someone looking there for a workspace they built with the classic version in Claude Cowork won't find it, because Claude Code does not offer classic projects.